To point clients at an authorization server, a Model Context Protocol (MCP) server returns a metadata document that names at least one. An empty list or a missing field breaks a MUST requirement of the 2026-07-28 MCP specification. The required field is `authorization_servers`, and the document that carries it follows RFC 9728, the OAuth 2.0 Protected Resource Metadata specification, which MCP servers are required to implement for indicating authorization server locations.